`note-extract-worker` is the subagent that does the extraction in clinical-note-extract, a skill in Anthropic's experimental Claude for Healthcare plugin. It is defined in `agents/note-extract-worker.md` with `tools: []` and follows the 7 hard rules in `references/rules.md`. Having no tools means untrusted note text structurally cannot reach write or network tools. Every worker sees exactly one note in a clean context, which avoids in-context batching and recall collapse.